Managed Agents is reached on Claude Models on Google Cloud (Anthropic managed) with the same Google Cloud SDK client used for other calls, such as `googlecloud.NewClient` in Go (these clients are in beta). The platform differs in two respects. It offers no MCP tunnels. Self-hosted workers are written by the developer, because the pre-built workers and the steps for environment keys don't apply here.

```go
import "github.com/anthropics/anthropic-sdk-go/v2/googlecloud"

client, err := googlecloud.NewClient(ctx, googlecloud.ClientConfig{})
```